**Troubleshooting an "Ask the Company" agent in Claude Cowork**

This entry covers an internal agent, built in Claude Cowork and saved as the skill `/ask-the-company`, that answers engineers' questions from company systems.

**The weekly gap report is missing from a folder on your computer.**
A scheduled task, created by asking Claude or by opening Scheduled in the sidebar, can list the questions the skill couldn't confidently answer and write them to a folder. To use a folder on your computer during that run, the computer must be on and awake with the Claude desktop app open. For a Friday 4pm task, check all of that for Friday at 4pm.

**The agent doesn't know where to look or whom to name.**
Check the working folder. It should contain the service catalog export, team directory, glossary and "where to find things" onboarding doc, and Claude needs access to it in the Claude desktop app. The agent consults these files as its routing table before searching anywhere else.

**It searches in the wrong order, or in systems it should avoid.**
Talk it through with Claude and layer the rules into the skill: the spaces and repos to search first and the systems that are off-limits. The "I'm not sure" threshold and the tone are set the same way.

**Drafts don't read the way your team writes.**
Put an example you like into the folder, and Claude matches its structure and voice.

**Review takes long because weak spots are hard to find.**
Add "flag anything you're not confident about" to the prompt, then read the flagged parts first.